Sakura Sim heard about a client that keeps MCP server connections open and wants to try it on a shared lab machine before putting anything permanent there. She can't find a separate package for it.

There isn't one: `mcpdo`, which is experimental, is a second bin in `@modelcontextprotocol/inspector`. For a trial with no install, she names the package with `npx -p`:

```bash
npx -p @modelcontextprotocol/inspector mcpdo --help
```

On her own laptop she installs the package globally:

```bash
npm install -g @modelcontextprotocol/inspector
mcpdo --help
```

When Sakura is unsure whether a flag exists, she asks the tool itself. Running `mcpdo help` prints every command and flag, and `mcpdo <command> --help` does so for one command. That built-in output is the complete and authoritative list.